Graceful degradation is the rule in SEP-2133, the Model Context Protocol (MCP) extensions proposal created 2025-01-21, for connections where only one party supports an extension. The supporting party MUST do one of two things: revert to core protocol behavior, or reject the request with an appropriate error if the extension is mandatory. Each extension SHOULD also document the fallback behavior that it expects. An extension is an optional addition that goes beyond the core specification.